For a monthly report, analyst Yuki needs three things about each retired memory-cleanup job: which store it read, which store it wrote, and how many tokens it consumed. She has been asking engineers to dig these up one at a time.

All three appear in the `BetaDream` object that the Claude API's Archive a Dream endpoint returns. A dream is an asynchronous job that reorganizes a memory store. This excerpt follows the example response:

```json
{
  "inputs": [{"memory_store_id": "x", "type": "memory_store"}],
  "output_behavior": {"type": "create_new"},
  "outputs": [{"memory_store_id": "memory_store_id", "type": "memory_store"}],
  "usage": {
    "cache_creation_input_tokens": 0,
    "cache_read_input_tokens": 0,
    "input_tokens": 0,
    "output_tokens": 0
  }
}
```

`inputs` and `outputs` are arrays, `output_behavior` is an object, and `usage` holds four token counts. If the archiving script saves each response, Yuki has her data. The Dreams API is in research preview, so these shapes may change without a deprecation period.